**Briefing in questions: Anthropic's guide to rolling out Claude Code**

*What does the guide cover?*
Hosted on claude.com, Anthropic's guide on scaling agentic coding across an organization explains how to transform an engineering organization with Claude Code, an agentic coding tool, on the path from pilot to production. It collects best practices for an organization-wide rollout of agentic coding tools.

*Where do the recommendations come from?*
Anthropic says that they rest on lessons learned from its customers and on insights from its Applied AI team.

*What does a company gain by doing this well?*
According to the guide, companies that succeed in deploying agentic coding at scale shorten their development cycles. Their engineers can turn their attention to architecture and innovation instead of repetitive implementation work.

*What happens when the rollout is haphazard?*
The guide warns of three problems that such organizations often face: adoption resistance, inconsistent results, and missed chances to fundamentally reimagine how software gets built.

*Is selecting the right product enough?*
The guide says that it is not. Drawing on Anthropic's work with engineering teams in various industries and at companies of different sizes, it states that "success isn't just about choosing the right tool." It asks leaders to orchestrate, thoughtfully, changes to:

- the workflows that engineers follow,
- team dynamics,
- skill development,
- and how the organization measures engineering success.